**An agent's workflow settings before a server-wide shutoff**

The agent's workflow settings are where an owner turns off dynamic workflows (beta) for one agent in self-hosted Claude Managed Agents. Owners of agents with the multiagent type `multiagent_20261001` should do so before the feature is turned off on the server, because a server with workflows off can't start a session with an agent that still has them. Any scheduled deployment or client that uses an earlier version of such an agent must also switch to the new version.